Reading a very large body of material and writing a very long answer are governed by two separate numbers. For Claude Sonnet 5, a legacy model that is still available, a synchronous Messages API response stops at 128K tokens, the model's max output. The larger figure, 1M tokens, is its context window. Prompts may mix images with text, but Claude Sonnet 5 responds in text only.